Suppose the host for your self-hosted Claude Managed Agents (beta) worker can send HTTPS requests out but offers nothing that Anthropic can call. That host can still claim sessions, provided a long-running process on it checks the work queue continuously. Such a process makes outbound HTTPS requests and nothing else. This way of claiming work is the always-on pattern.